How large a job can an agent take on in one go? A mobile-game studio asks this because its nightly analytics export unpacks to about 12 GB of player events, and the studio wants an agent to summarize them.

A cloud sandbox in Claude Managed Agents (beta) has up to 8 GB of memory and up to 10 GB of disk space. The unpacked export is larger than the disk, and loading it whole would exceed the memory. The studio should split the events into smaller batches and have the agent process one batch at a time.

Fetching those batches depends on network access, which is set on each environment as either `unrestricted` or `limited`. The studio picks the mode when planning how data arrives. These figures apply to `cloud` environments; self-hosted sandboxes run on your infrastructure with whatever your worker provides.